**Which Anthropic plugins to read when learning the Claude Code layout**

Someone learning to structure a Claude Code plugin needs to place the `plugin.json` manifest in `.claude-plugin/` and keep component directories such as `skills/` at the plugin root. Reading a whole, finished plugin shows that layout in practice, and Anthropic's own plugins serve this purpose. They are kept in the `plugins` directory of the `anthropics/claude-plugins-official` GitHub repository, and two of the examples to open there are `code-review` and `feature-dev`.